**Q: Glob keeps turning up files that I've gitignored. I thought Claude Code's search tools all honored `.gitignore`?**

Only Grep does by default. The two tools behave in opposite ways:

- **Glob** (file name search) disregards `.gitignore` by default, so gitignored files appear next to tracked ones.
- **Grep** (content search) respects `.gitignore` and skips those files. To search one anyway, Claude passes that file's path directly.

To make Glob respect `.gitignore`, set this environment variable before launching Claude Code:

```
CLAUDE_CODE_GLOB_NO_IGNORE=false
```

On macOS, Linux, and WSL, both tools are absent from the default tool set, so this matters there only in sessions where they have been restored, for example through `--allowedTools`.